**Q: With Sonnet 5 on the 1M window, Claude Code auto-compacts at roughly 934K tokens, right? I've been planning long sessions around that number.**

That figure is the old one. Claude Code 2.1.247 (August 26, 2026) changed Sonnet 5's default auto-compact window to the model's full 1M context. Auto-compact is the automatic compaction of a conversation once it reaches a token threshold. After the change, Sonnet 5 sessions on the 1M window auto-compacted at about 967K tokens instead of about 934K.

Keep the conditions in mind when you plan. The change applied to Sonnet 5, to its default auto-compact window, and to sessions on the 1M window. Both numbers are approximate, and an installation older than 2.1.247 predates the move to about 967K.